**Which tool is exempt from the no-change rule after compaction?**

When a Claude API conversation on a preserved-thinking model such as claude-opus-5-6 is compacted (beta, `compact-2026-09-04`) and some turns are retained, their thinking depends on a stable system prompt and tool set. Three stages must match in `system` and `tools`: the requests that generated the thinking, the request that compacts, and every later request. A single kind of tool falls outside this requirement. It must be unreferenced by anything so far, and it must carry the setting `defer_loading: true`.